**Q: I figured that since I configure our telemetry collector in the Enterprise Admin Console, Anthropic relays Claude Code's OpenTelemetry data to it. Is that how it works?**

No, Anthropic isn't in that path. If you fill in **OTLP endpoint** in the Enterprise Admin Console, Claude Code in the terminal sends OpenTelemetry data straight from the developer's computer to your collector.

Claude Code sends metrics and logs, plus traces if **Export traces** is on. Prompts, responses, tool details, tool content, and raw API bodies are sent only if you select them under **Content capture**. Selecting prompts sends responses too, and raw API bodies include prompts, responses, and tool content even when you didn't select those.